A building-code lookup tool shows architects how much text each query processed. After the developer turned on prompt caching for a 200k-token reference document, the counter dropped to 50 for a typical question.

Nothing was lost. In Claude API usage data, `input_tokens` covers only the tokens after the last cache breakpoint, not everything in the request. A 50-token question on top of a 200k-token cached document therefore reports `input_tokens: 50`, although the real input is 200,050 tokens. The remainder appears under `cache_read_input_tokens` (read from the cache) or `cache_creation_input_tokens` (written to the cache).

The counter should display the sum of the three fields:

```text
total_input_tokens = cache_read_input_tokens + cache_creation_input_tokens + input_tokens
```

With cached content, `input_tokens` is typically far smaller than this total.